**How a failed Idira SWA token exchange is diagnosed**

Secure Workload Access (SWA) is the SPIFFE implementation in Idira (formerly CyberArk) Secrets Manager. It issues a workload a JWT-SVID, a short-lived JSON Web Token that carries the workload's SPIFFE ID. Workload Identity Federation (WIF) trades that token for an Anthropic access token for the Claude API. A rejected trade reaches the caller as a `401` `authentication_error`. The specific reason is recorded in the Claude Console on the **Authentication events** tab, which lists the workload's token exchanges.

Four reasons have SWA-specific fixes.

`jwt_issuer_mismatch` concerns the token's `iss` claim. When `iss` holds the SWA trust domain's issuer URL, copy that value exactly into the federation issuer's `issuer_url`. A trailing slash counts as part of the value.

`jwt_kid_not_in_jwks` calls for a look at the issuer behind the federation rule. It should carry the SWA issuer URL and not the issuer URL of the Kubernetes cluster. If the URL is already correct, key rotation and caching are the next things to investigate.

`match_subject_prefix` concerns the `sub` claim. When `sub` is the SPIFFE ID of the workload, or of the spiffe-helper that writes its token file, change the rule's `subject_prefix` so that it matches.

`jwt_lifetime_too_long` can be solved on either side. The SWA trust domain's `jwt.token_ttl` can be lowered, or the federation issuer's maximum lifetime can be raised in the Claude Console.

Two of these fixes are conditional on what the token contains, so read `iss` and `sub` before editing the issuer or the rule.